A release manager at a payroll software firm inherited an on/off switch for a new dashboard, along with several rules that a former colleague attached to it. She needs to see which rules exist, edit one, switch another off and remove an obsolete one.

The Wingify plugin for Claude has a separate group of six tools for feature flag rules, apart from its tools for the feature flags themselves. She can start with `fe_list_feature_flag_rules_tool` and inspect a single rule with `fe_get_feature_flag_rule_tool`. The edit uses `fe_update_feature_flag_rule_tool`, the switch uses `fe_toggle_feature_flag_rules_tool`, and the removal uses `fe_delete_feature_flag_rule_tool`. New rules come from `fe_create_feature_flag_rules_tool`. The names differ in number: Wingify's create, list and toggle tools say "rules", while its get, update and delete tools say "rule".